**Claude's mobile app restriction is just an on/off switch, right?**

No, it has three options. The Mobile app restriction menu, which Owners on Claude Team and Enterprise plans use to control whether members reach the organization from the Claude mobile apps, offers No restriction, Block unmanaged apps, and Block all mobile apps. The middle choice, Block unmanaged apps, allows only Claude for Intune, which is for iOS and applies on Enterprise plans that have set it up. An Owner picks among these three in Organization settings.